The checklist in the `/legal-clinic:build-guide` skill, part of Anthropic's legal-clinic plugin for law school clinics, asks the supervising attorney, "When must the student stop and get your sign-off?" It names four examples of such points: filing, sending something to a client, making a representation, and advising on strategy. The question is one item the supervisor's practice-area guide should address.